When an email listener in Anthropic's Email Agent Demo needs to tell the user about something, it sends a message with an urgency level of `"high"`, `"normal"` or `"low"`. That level goes in the `priority` option of the second argument. The call is `context.notify(message, { priority })`, a method on `ListenerContext`, the object through which listeners perform their actions.